**Reading the console output of a Claude calendar tool run**

Five printed lines summarize a one-call tool exchange on the Claude Messages API. The program uses the Anthropic Python SDK, the model `claude-opus-5-6` and one tool, `create_calendar_event`. The user wrote: "Schedule a 30-minute sync with alice@example.com and bob@example.com on Monday, March 30, 2026 at 10am." The expected output is:

```text
stop_reason: tool_use
Tool: create_calendar_event
Input: {'title': 'Sync', 'start': '2026-03-30T10:00:00', 'end': '2026-03-30T10:30:00', 'attendees': ['alice@example.com', 'bob@example.com']}
stop_reason: end_turn
I've scheduled your 30-minute sync with Alice and Bob for Monday, March 30 at 10am.
```

**Line 1** is the `stop_reason` of the first response. The value `tool_use` signals that Claude is waiting for the calendar result.

**Lines 2 and 3** come from the `tool_use` content block. Since a response might place text blocks before that block, the program scans for it by type:

```python
tool_use = next(block for block in response.content if block.type == "tool_use")
print(f"Tool: {tool_use.name}")
print(f"Input: {tool_use.input}")
```

The input shows `claude-opus-5-6` converting a sentence into arguments that fit the tool's schema. The date and "10am" became `start`, the 30-minute length shows up in `end`, and the two addresses became the `attendees` array. The optional `recurrence` field is absent.

**Line 4** belongs to the follow-up response, `followup`, which arrives after the program has sent the tool's result. Here `end_turn` means that the content is addressed to the user.

**Line 5** is that reply, taken from the text block of the follow-up response:

```python
final_text = next(block for block in followup.content if block.type == "text")
print(final_text.text)
```